Someone contributing a cookbook to anthropics/claude-cookbooks on GitHub is asked to say in the pull request what that cookbook demonstrates and why it has value. For any kind of pull request, cookbook or not, the author is asked to describe the changes clearly and in detail. The prompts appear as comments in the file:

```markdown
<!-- Provide a clear and detailed description of your changes. -->
<!-- For cookbook contributions, explain what the cookbook demonstrates and why it's valuable. -->
```

Both lines sit under the Description heading of the repository's pull request template.